Finding out which macroeconomic series LSEG offers for a country is done with wildcard patterns over the series mnemonics (their short identifiers), for example `US*GDP*` or `US*CPI*`. The indicators wanted are quarterly GDP growth, monthly CPI/inflation, the monthly unemployment rate and the policy or central bank rate. In the LSEG Financial Analytics Plugin, the `/macro-rates` command instructs Claude to pull all of these in its second step by calling `qa_macroeconomic`.